**Neither missing a call nor running it twice**

Two mistakes threaten a client once a Claude Managed Agents (beta) agent can work in parallel with its tool calls, the behavior that async tools turn on. Waiting for a webhook or an idle event can leave a call unanswered, because neither is sure to arrive. Running everything that idle events list can repeat a call, because more than one of them may name it. The fix is to respond to the event of the call itself, one time per call, obtained from an open event stream or from event listings that include `running` sessions.